`client.files.list()` and `client.files.retrieveMetadata(fileId)` are the two Claude API TypeScript SDK methods that describe files kept in the Files API. The first goes through the stored files and needs no ID. The second reports on one file and requires its ID up front. Either result exposes `filename` and `size_bytes`. Both run on SDK 0.119.0 or later without a beta header.

```typescript
for await (const f of client.files.list()) {
  console.log(f.filename, f.size_bytes);
}

const meta = await client.files.retrieveMetadata("file_011CNha8iCJcU1wXNR6q4V8w");
console.log(meta.filename, meta.size_bytes);
```